**In the Zoom plugin's Rivet starter, the OAuth redirect URI is a top-level option next to `clientId`, right?**

No, it is nested. The getting-started pattern in the Zoom plugin from Anthropic's knowledge-work-plugins repository configures OAuth installation through an `installerOptions` object passed to `TeamChatClient`, the Zoom Rivet client for Team Chat. That object has two fields. `redirectUri` is taken from the `RIVET_REDIRECT_URI` environment variable, and `stateStore` is taken from `RIVET_STATE_STORE_SECRET`:

```javascript
installerOptions: {
  redirectUri: process.env.RIVET_REDIRECT_URI,
  stateStore: process.env.RIVET_STATE_STORE_SECRET,
},
```

Only `installerOptions` itself sits at the top level, alongside `clientId`, `clientSecret`, `webhooksSecretToken` and `port`.